Three hours is the time in which League now practices doing what it would once have called two weeks of scope, according to CTO Dan Galperin in Anthropic's Claude Enterprise case study. The healthcare company organizes this work in small pods of three or four people. Each pod handles scoping, building and landing production-ready code, placed behind a feature flag, in one sitting. These sessions are called micro-sprints, and League's two-week sprints gave way to them.